# Troubleshooting the unified HIPAA configuration in Claude Enterprise

**The Apply unified HIPAA configuration button is grayed out.** Confirm that you are the Primary Owner and that your email address is verified. When both are true, follow the message beside the button, or contact your account team if you have one.

**A connector shows Blocked after moving from the Claude Code and Cowork (local mode) configuration.** No Owner had accepted its terms. In Organization settings > Connectors, accept the terms and set tool permissions again, one connector at a time. Members can't use a connector managed in organization settings until an Owner accepts its terms. Acceptance adds no coverage under your Business Associate Agreement (BAA).

**GitHub, network egress, or "Always allow" stopped working after that move.** An Owner restores GitHub in Connectors, network egress in Capabilities > Code execution, and "Always allow" in Capabilities > Tool approvals. Review your network policy before restoring the first two, because each can open an outbound path from cloud sessions.

**New cloud features aren't on.** Wait one hour after applying. In Capabilities, confirm that chat and code execution are on, then enable Chat and Cowork unified, the switch for unified Claude. Next, on the Claude Code page, enable cloud sessions before Remote Control. With custom roles, check that each role includes the feature.

**I can't find a switch for a feature.** Some features have none under this configuration:

- Web fetch (cloud sessions included), computer use, the built-in browser, and "Skip all approvals" mode
- Cowork in the cloud and Dispatch
- Claude Tag, Claude Code Review, and Claude Security
- Self-hosted environments and MCP tunnels
- The new version of projects (beta)
- The plugin directory, Channels, and Claude Code usage analytics
- Sharing artifacts outside the organization, session export, and feedback